**Forum reply: "Which beta header turns on system messages in `messages`?"**

*The question.* A developer wants to append `{"role": "system", "content": "..."}` to a Claude API conversation to deliver an operator instruction mid-session. Their service calls both Claude Sonnet 5 and Claude Mythos 5.1. They plan to try the entry everywhere, catch any error and retry another way, and they ask which header enables the feature.

*The reply.* There is no header to add. Mid-conversation system messages need no beta header; availability depends on the model and the platform.

The supporting models are Claude Haiku 5.5; Claude Sonnet 5.5 and Claude Sonnet 5.6; Claude Opus 4.8, Claude Opus 5, Claude Opus 5.5 and Claude Opus 5.6; Claude Fable 5, Claude Fable 5.1 and Claude Fable 5.2; and Claude Mythos 5, Claude Mythos 5.1 and Claude Mythos 5.2. Your Claude Mythos 5.1 traffic is therefore covered, provided the platform you call it on offers the feature. Claude Sonnet 5 is missing from that list on purpose. It does not support the entry, and operator instructions for it go in top-level `system`.

Drop the try-and-retry plan. A caught error is not the way to learn whether the feature is available. Your code already knows the model ID and the platform before it builds the request, so branch on those two values.

For combinations where the entry is unsupported, the general fallback is to write the instruction in a `<system-reminder>` block inside a user turn. That block behaves the same for prompt caching as the system message does. Bear in mind that it is still user-turn text, so anything that can write to user-visible input can forge one, which a `role: "system"` message does not allow.